**Claude SDK spans: what the `anthropic` package emits**

Claude SDK spans are OpenTelemetry spans (timed steps with a name, kind, status and attributes) that the `anthropic` Python package emits inside your process. There are two types. Each request that the SDK sends produces one span of kind CLIENT. Each tool that the SDK's tool-runner helper executes produces one span of kind INTERNAL. SDK spans were in beta as of October 13, 2026, so their names and attributes can change between versions.